A furniture retailer wants its whole staff using Claude this quarter. Nothing in the rollout objective asks for a trial or a review, and only the e-commerce developers write code. Dmitri, the Claude Enterprise admin, wants a plan that serves both facts.

The approach that fits is "broad first, specialized where needed." It grants every group the general-purpose surfaces (a surface is a place where members use Claude) and gives specialized surfaces only to groups whose daily work calls for them. It is the choice when two conditions hold: the rollout objective doesn't call for holding a surface back, and only some groups need the specialized surfaces.

Dmitri switches the surfaces on organization-wide and adds Claude chat and Claude Cowork to every group's Custom role. He adds Claude Code only to the developers' role and brings in the platform lead to configure its boundaries.